Changes in the Claude Tag API, which is in beta and limited to Claude Enterprise organizations, are safe to repeat with a single exception: creating a Bundle. For every other change, a second identical request leaves the resource in the state that the first request produced. Attaching a Claude Tag Bundle illustrates this. Send the attach request again, and the API answers `200` with the Bundle target that already exists.